**Dosing math, species tables and a technician's checklist**

An aquarium maintenance company gives `claude-opus-4-8` a very long prompt that mixes a visit checklist, fish compatibility tables and a worded-out formula for water treatment doses. The developer already has the formula as a working script and would rather have it run than described.

An Agent Skill accommodates all three materials. Claude operates in a virtual machine with filesystem access, and a Skill is a directory there containing instructions, executable code and reference materials. This gives capabilities beyond what prompts alone can provide. The layout resembles an onboarding guide prepared for a new team member:

- `SKILL.md` holds the visit checklist as the main instructions.
- `REFERENCE.md` holds the compatibility tables.
- `scripts/` holds the dosing script.

On the Messages API, the request must include the code execution tool, since Skills run in its container.